The import from Claude for Government Web (the web app) into Claude Desktop only copies data. If the import fails, try it again. If it keeps failing, or if something you expected is missing afterward, ask your administrator. The import is started from the **Import & export** page in Claude Desktop's **Settings**.